Two questions about reference answers deserve early attention when auditing an eval that compares Claude models or configurations. Can the tested system get at the correct answers? Were those answers produced from one of the models now being compared? A yes to either means the scores are likely to mislead outright, which is worse than being noisy. The first defect is called reachable ground truth and the second is gold derived from a model under comparison; both rank at top severity.